Screenshots in a colleague's update notes don't match what a developer at a board game publisher sees. Her admin page for Claude's link to the print-run tracker looks sparse: there is no section for tokens and no message across the top. She wonders whether her browser is hiding something.

Nothing is hidden. In Claude Enterprise, an MCP tunnel page in **Organization settings > Tunnels** with no **Connect tokens** section and no banner indicates a research preview tunnel in an organization that doesn't have access to MCP tunnels. Research preview access doesn't carry over, so there is no upgrade command to run yet. She asks the publisher's Anthropic account team for access to MCP tunnels, then checks the tunnel's page again to see which migration steps it points to. Meanwhile, the research preview tunnel in claude.ai keeps working.